`report:read` is the scope, meaning the permission an app is granted, that the REST API Reports reference of the partner-built Zoom plugin names as required for viewing reports through the Zoom REST API. The reference, part of the GitHub repository anthropics/knowledge-work-plugins, describes it as "View reports". It is the only entry under "Required Scopes" in that file, which covers endpoints such as `GET /report/daily` and `GET /report/users`.